An October 2026 reliable knowledge cutoff, the date through which a model's knowledge is most extensive and reliable, is available from two current Claude models. The cheaper one, at $2 / $10 per million tokens (input / output), is Claude Sonnet 5.6, and the one at twice that rate, $4 / $20, is Claude Opus 5.6. Choosing either gives 1M tokens of context, 128K tokens of max output, a Claude API default effort of `medium`, and always-on adaptive thinking, where the model decides how much to think.